A `500` error on older files, appearing after an operator changed where a self-hosted Claude Managed Agents server stores Files API contents, can point to the previous store having been a directory. Changing back to that directory ends the error. An earlier bucket differs, since the server can still read one that it has access to. This behavior belongs to the preview Files API on self-hosted servers.